Accounting firms and bookkeepers who serve multiple clients can bring several client companies together under a single login when working with QuickBooks Online and Xero from Claude. Invited team members get per-user access limited to the companies they work on, and each tool call is logged. These three features are how the Claude marketplace listing describes the firm-oriented design of NumbersGame MCP.